**How many Claude use-case guides are there, and on what?**

*Student looking for a capstone project. I'd like to pick something Anthropic already explains how to build.*

Five. Claude is designed to excel in a variety of tasks, and Anthropic publishes in-depth production guides for these common use cases:

- **Legal summarization:** summarizing legal documents to extract key information and expedite research.
- **Commerce agents:** shopping and merchant agents built from an open-source blueprint.
- **Ticket routing:** classifying and routing customer support tickets at scale.
- **Content moderation:** content filtering and general moderation.
- **Customer support agents:** intelligent, context-aware chatbots for support interactions.

Choose the one closest to your interests and build from its guide.